**Skills in Claude for repeat legal reviews**

A skill in Claude encodes a workflow, so similar tasks can be run later with the same process. Legal review shows how one gets made. You have Claude review an NDA against your playbook, the document holding your team's positions, and you follow up to adjust or correct the result to your standards. Saving that process as a skill lets Claude apply the same steps to the next NDA.